Getting video running in a Zoom Contact Center web integration takes a created client, an initialization that passes an entry identifier (with metadata if wanted), and then a step that starts the video. The integration finishes the sequence by handling the `video-start` and `video-end` events. This order comes from the partner-built Zoom plugin for Claude, whose "Web Lifecycle and Event Model" reference labels it the Video Client Runtime.